Estimating what a Claude API workload will cost can take more than the base input and output token prices, because Claude Platform also has batch discounts and prompt caching rates. A developer who needs those figures will find them listed with the rest of Anthropic's complete pricing. The place to look is the Pricing page at https://platform.claude.com/docs/en/about-claude/pricing.